Midway through the month, an engineering director named Aiko asks her billing admin to give the platform team one shared pot of money for Claude. Right after setup, she notices that the team's spending from earlier that month isn't counted against it and wonders whether something broke.

Nothing did. On Claude Enterprise plans, a group can optionally have a pooled budget, one monthly budget shared by the whole group, in addition to the per-user spend limit that applies to each member. A pooled budget begins counting spend only after it is created, so the platform team's earlier usage that month falls outside it. The budget resets each month.

Group spend limits are managed in Organization settings > Usage by Owners, Primary Owners, and custom roles whose Billing permission is set to "Can manage."